Mei, a market researcher, received several ZIP files after asking Claude for a copy of her data. She extracted them all into one desktop folder and then found that parts of her history seemed to have vanished. A Claude data export can arrive in pieces: some newer chats may be in a separate ZIP file, and a large export may split its list of artifact links across several ZIP files. Files with the same name may overwrite each other when they are unzipped together.

The fix is to unzip each ZIP file into its own folder. One limit remains even when she does this correctly. In the newer chats that come in a separate ZIP file, long tool results may be shortened and some details left out.